An app using the Zoom Video SDK on Web can tell when it is safe to send custom commands by watching a boolean that arrives whenever the command channel's connection changes. A value of `true` signals a connected channel, while `false` signals a disconnected one. The event that delivers it is `command-channel-status`, handled this way in the Zoom plugin of Anthropic's knowledge-work-plugins repository:

```javascript
client.on('command-channel-status', (status) => {
    if (status === true) {
        console.log('Command channel connected - ready to send');
    }
});
```